Claude Platform on AWS supports keep-tail compaction in beta on the Messages API. With it, older turns are summarized and recent turns follow the summary word for word. The supported models are Claude Fable 5.2, 5.1 and 5; Claude Opus 5.6, 5.5, 5, 4.8, 4.7 and 4.6; Claude Sonnet 5.6, 5.5, 5 and 4.6; and Claude Haiku 5.5. No Claude Mythos model is listed for the feature on this platform.